# `ChatbotClient` and `TeamChatClient` Compared in the Zoom Rivet Multi-Client Example

The multi-client example in the Zoom plugin's rivet-sdk skill (in Anthropic's knowledge-work-plugins repository) runs two Zoom Rivet clients side by side. Their configurations overlap in credentials and differ in module, port and installer settings.

| Setting | `ChatbotClient` | `TeamChatClient` |
|---|---|---|
| Module | `@zoom/rivet/chatbot` | `@zoom/rivet/teamchat` |
| Port variable | `RIVET_CHATBOT_PORT` | `RIVET_TEAMCHAT_PORT` |
| Fallback port | 4001 | 4002 |
| `clientId` | `RIVET_CLIENT_ID` | `RIVET_CLIENT_ID` |
| `clientSecret` | `RIVET_CLIENT_SECRET` | `RIVET_CLIENT_SECRET` |
| `webhooksSecretToken` | `RIVET_WEBHOOK_SECRET_TOKEN` | `RIVET_WEBHOOK_SECRET_TOKEN` |
| `installerOptions` | not given | `redirectUri` and `stateStore` |

**What they share.** Both constructors read the same three environment variables for their credentials, so one client ID, one client secret and one webhook secret token serve the pair.

**Where they differ in code.** Each class is imported from a separate module, and each receives its own `port` option. Only the Team Chat client carries `installerOptions`:

```javascript
installerOptions: {
  redirectUri: process.env.RIVET_REDIRECT_URI,
  stateStore: process.env.RIVET_STATE_STORE_SECRET,
},
```

The chatbot client's constructor has four options in total (`clientId`, `clientSecret`, `webhooksSecretToken` and `port`) and no installer block.

**Where they differ in operation.** The example stores the two port numbers in constants named `CHATBOT_PORT` and `TEAMCHAT_PORT`, and its operational notes give each one a role. Chatbot events are to be subscribed to the `CHATBOT_PORT` endpoint. The Team Chat OAuth install flow is to be completed against `TEAMCHAT_PORT`, the port of the client that holds `redirectUri` and `stateStore`.